**Job numbers that count upward**

Kofi's translation-batch server, built on the Model Context Protocol (MCP), labels background jobs with the database row number: 1041, 1042, 1043. Anyone holding one label could try the next.

That scheme is not allowed in the Tasks extension, `io.modelcontextprotocol/tasks`, where a server returns a `taskId` that the client uses to poll with `tasks/get`. SEP-2663 (created 2026-04-27, Final) says a server MAY use task IDs as bearer tokens for its stored state, meaning the ID itself acts as a credential. It also says servers MUST generate task IDs with sufficient entropy that a third party cannot enumerate or guess them.

Kofi should replace the counter with high-entropy IDs. Unguessable IDs do not remove the separate requirement that servers perform authentication and authorization checks on each task-related request.